**Worked example: two failures after copying a project on Windows**

Suppose a developer copies a Zoom Video SDK React Native project into a deeply nested folder on a Windows machine and tries to run it on Android. The troubleshooting guide in the Zoom plugin's video-sdk skill (repository anthropics/knowledge-work-plugins) describes two failures that fit this situation.

The native build stops first. CMake and Gradle report errors in native modules, and `build.ninja` goes through dirty/regeneration failures again and again. The guide associates this pattern with deep paths on Windows. Following its fix, the developer relocates the project to a short path, using the guide's example `C:\temp\rn-video-sdk-example`, cleans the Android artifacts and rebuilds from the new folder.

Now the build completes, but the app opens on a red screen. The message, raised in `src/App.tsx` or in the startup bundle, says the module cannot be found: Metro, the bundler, cannot resolve `@zoom/react-native-videosdk`. According to the guide, the root cause is the dependency entry. It points to a relative local link, `../`, and that link does not resolve in the layout of a copied project.

The remedy has three parts. The developer pins and installs a published package version, for example `@zoom/react-native-videosdk@2.4.5`, then reinstalls node modules, and then restarts Metro.

Both problems involve where the project lives, yet their fixes differ. The native build failure is handled by shortening the path, while the Metro error is handled by installing a published version so that the dependency no longer relies on the `../` link.